**We're on Claude Platform on AWS. Will our key admins hear about a failed EFS bucket check?**

*A friend at another company said the alerts go to whoever manages encryption keys, so I planned our on-call around those people.*

Your friend described the usual case, but your platform is an exception. When a check of a customer-owned bucket fails under Enterprise Frontier Safeguards (EFS, in beta), Anthropic usually emails the organization members who can manage encryption keys. That holds even for a **Draining** bucket, one that no workspace uses anymore. On Claude Platform on AWS, and on Claude Models on Google Cloud (Anthropic managed), the email usually goes instead to the person who completed your organization's setup. Find out who that was. In every case the email is usual, not guaranteed.